**Claude API models with non-deprecated status for `budget_tokens`?**

*Direct Claude API, Messages endpoint. Which ones?*

Three: Claude Mythos Preview, Claude Opus 4.5 and Claude Haiku 4.5. On these models the Claude API's Messages API marks extended thinking, where you give Claude a token budget for reasoning before its answer, as available. A Python SDK request for Claude Haiku 4.5 looks like this:

```python
client = anthropic.Anthropic()

response = client.messages.create(
    model="claude-haiku-4-5",
    max_tokens=16000,
    thinking={"type": "enabled", "budget_tokens": 10000},
    messages=[{"role": "user", "content": "Is 221 prime?"}],
)
```

Extended thinking as a whole is a legacy feature, so prefer adaptive thinking on any model that accepts both modes.